**Concrete targets for debugging with Claude Code**

Concrete targets give Claude Code something to work toward, and acceptance criteria that set the expected behavior against the actual behavior supply them. One such statement is "Expected: API returns 200 status with user data. Actual: Returns 401 with 'invalid token' message." Because code that Claude Code cannot see is code it cannot debug, the related code files, configuration files or data should accompany the report. Both points come from Anthropic's guide on scaling agentic coding.